Aisha, a data engineer at a weather service, defined a custom tool called `station_lookup` for her agent. When listing the tools whose links the agent may open, she typed `Station_Lookup` and wants to know whether the capital letters matter.

They do. In the Anthropic Terraform provider's `anthropic_beta_agent` resource, `web_fetch.url_sources.client_tool_results` can hold an `only.tools` list, for tools whose results contribute URLs that web_fetch may fetch, or an `except.tools` list, for tools whose results do not. Every entry in either list requires a `name` string giving the name of the tool. That name is compared exactly, so upper and lower case letters are different, and `Station_Lookup` does not match `station_lookup`.

Each name must also be a custom tool in the same `tools` array, so Aisha copies the spelling from her tool's definition:

```terraform
client_tool_results = {
  only = { tools = [{ name = "station_lookup" }] }
}
```